One cell in a budget spreadsheet is misleading a team that summarizes customer survey answers overnight. The developer typed in a single cache-read percentage and applied it to every Claude model under consideration.

The Claude Platform Pricing page, https://platform.claude.com/docs/en/about-claude/pricing, is the place to fill in each row. It holds the full price list, including batch discounts and prompt caching rates.

Cache reads need a per-model lookup because no single figure fits all models. They cost 2.5% of the base input price on Claude Fable 5.2, Claude Mythos 5.2, Claude Fable 5.1 and Claude Mythos 5.1. The rate is 5% on Claude Opus 5.6, Claude Opus 5.5, Claude Sonnet 5.6 and Claude Sonnet 5.5, and 10% on other models. For Claude Fable 5.1, that means $0.25 per million tokens against $10 for input. Batch API requests are 50% off input and output.